**New to plugins here. When I type `/commit-push-pr`, how does Claude know what I changed or which branch I'm on? I never paste anything in.**

The command file supplies that information itself. In Anthropic's commit-commands plugin, `commit-push-pr.md` has a Context section containing inline shell commands, each written as an exclamation mark followed by the command in backticks:

```
## Context

- Current git status: !`git status`
- Current git diff (staged and unstaged changes): !`git diff HEAD`
- Current branch: !`git branch --show-current`
```

Each line provides one piece of repository state. `git status` gives the current status, `git diff HEAD` gives both the staged and the unstaged changes, and `git branch --show-current` gives the name of the current branch. The task instructions that follow begin with "Based on the above changes", pointing Claude back to this context.